Searching a token response for an ID to pass to the logout call, the developer of a mobile birdwatching log finds none. The app signs people in with a Claude account and ships as a public client, which sends no client assertion.

No such ID exists for signing in with Claude, a Beta Service whose parameters can change. A sign-in has no user profile, and its token response has no `connection_id`, so a revocation request identifies what to revoke with `token`. A public client sends only these two parameters:

```text
client_id=<your client ID>
token=<the token to revoke>
```

If a public client sends `connection_id` or `user_profile_id` instead, the revocation endpoint returns `unauthorized_client`, and the fix is to send `token`. For a sign-in that included `offline_access`, the newest refresh token or the access token that came with it ends the whole sign-in connection.